**Retention of local session content: a textbook account**

Anthropic holds the captured content of local sessions, the Claude conversations that Claude Enterprise users run on their own machines and that the Compliance API returns. Three questions settle how long that content lasts.

*What is the unit?* Retention operates on individual calls. A local session is the series of Claude API inference calls a client makes, and each call ages separately. `created_at` marks the earliest call still retained and `updated_at` the last one, both in UTC. As early calls expire, `created_at` moves later while `updated_at` is unaffected. When no call remains, the session is not returned.

*How long is the period?* The default is 6 years from capture. The organization that ran the session can replace it with a finite custom conversation retention period, longer or shorter, set in claude.ai on the Data and privacy page under **Organization settings**. Scope matters: a period for chats or for all data counts, whereas one for projects or artifacts leaves local sessions untouched. Organizations with HIPAA readiness enabled follow a different rule. The 6-year default is not used; content is stored for 30 days from capture, or for the custom period when that is shorter.

*What happens when the period is edited?* An edit acts on reading and on storage differently. Reading follows the present setting: the moment it changes, the endpoints stop returning activity older than the organization's current period. Storage follows the past: every message is kept for whatever period was in effect when it was captured. Content that has already expired stays gone even if an administrator later chooses a longer period.